**Starting Claude Code in restricted mode without the flag**

There are two equivalent ways to launch a Claude Code session in restricted mode. One is to pass `--restricted` on the command line. The other, available in Claude Code v2.1.248 and later, is to have `CLAUDE_CODE_RESTRICTED` set to `1` before `claude` starts. Writing it under the `env` key of `settings.json` does not work, since that location is disregarded for this particular variable.